**Who has the last word on a breaking change to the MCP spec?**

Final approval of breaking changes and major spec revisions is a Core Maintainer privilege in the Model Context Protocol (MCP) project, according to SEP-2148, the Contributor Ladder created 2026-01-15. The same group has voting rights on SEPs (Specification Enhancement Proposals) and approves new Maintainers. Core Maintainers hold governance voting rights, which come with an expectation that they participate in governance. They also have administrative rights to all MCP GitHub repositories, and `MAINTAINERS.md` lists them under the Core Maintainer title. Lead Maintainers, the project founders, retain veto authority over any decision.